Comparing fast mode usage with standard usage on the Claude API means splitting the usage report by speed. This cURL request to the legacy Usage and Cost API does so per model and per day for a Claude Console organization:

```bash
curl "https://api.anthropic.com/v1/organizations/usage_report/messages?\
starting_at=2026-02-01T00:00:00Z&\
ending_at=2026-02-08T00:00:00Z&\
group_by[]=speed&\
group_by[]=model&\
bucket_width=1d" \
  -H "anthropic-version: 2026-10-21" \
  -H "x-api-key: $ANTHROPIC_ADMIN_KEY"
```

To keep just one speed, either `fast` or `standard`, use the `speeds[]` filter, as in `speeds[]=fast`.